Inside a music theory app, one button names a chord and another writes a four-part harmonization. The developer has been appending "keep it quick" or "think really hard" to prompts sent to Claude Sonnet 5.6 (`claude-sonnet-5-6`) and wants a real setting.

Claude Sonnet 5.6 always uses adaptive thinking, in which Claude determines when and how much to think. In that mode, a Messages API request steers depth with the `effort` parameter, not a token budget. It belongs in `output_config`:

```json
"output_config": {"effort": "medium"}
```

There are five levels. From least thinking to most, they are `low`, `medium`, `high`, `xhigh`, and `max`. Chord naming can go out at `low` and harmonization at `high`. Support for `xhigh` and `max` differs by model, so she should check the model list on the Effort page before sending either.